**What was the "winning formula" that Perplexity talked about in connection with Claude?**

The phrase came from Aarash Heydari, an infrastructure engineer at Perplexity, in Anthropic's customer story about the answer engine. He meant the pairing of Claude models with Perplexity's RAG (retrieval-augmented generation) system. In his words: "By integrating Anthropic's most advanced Claude models with our RAG system, we've found a winning formula that helps us meet the needs of our free and paid users." He connected it to Perplexity's goal, which he described as consistently delivering "an exceptional question-answering service" to its users. The story covered Claude 3.5 Sonnet, Claude 3 Opus and Claude 3 Haiku.